# Incident review: the Admin API key that outlived its creator's sign-out

**Summary.** In this example, a Claude Enterprise security team investigated the account of Dana, an `owner`. They signed her out with the beta Admin API endpoint `POST /v1/organizations/users/{user_id}/sign_out` and received a 200. A script that used an Enterprise Admin API key Dana had created went on making calls.

**What worked.** The team's key carried the `write:members` scope, which is enough to sign out an owner. It also covers members with the `membership_admin` role and members whose custom roles include the permission to manage owners. The engineer who created the team's key had since left the organization, and that made no difference: the key keeps working after its creator changes role or leaves.

**What the team assumed wrongly.** They expected the sign-out to stop everything tied to Dana. These items are outside its reach:

- API keys, including Admin API keys that the person created.
- Computers linked to Cowork, which stay linked.
- Anything already stored on the person's devices.
- Claude Code cloud sessions, whether on Anthropic's infrastructure or in a self-hosted environment. Work in progress during the request or starting soon after can fail, but the session carries on.
- Routines triggered by a schedule or by GitHub events, which keep launching new sessions.

**Fix.** An Enterprise Admin API key stops when it is deleted. The team opened **API** under **Organization settings** in claude.ai and deleted Dana's key in the **Keys** section of that API settings page. Had the key not been listed there, the place to delete it would have been the API keys page of admin.claude.com.

**Follow-up.** The investigation procedure now treats key deletion as its own step, and it notes that the **Sign out everywhere** action also leaves cloud sessions and routines running.